**Retry worker gets "does not belong to this organization". Cause?**

*Claude API, fallback credit token, separate service for retries.*

Your worker is calling from a different organization than the one whose request was refused. A fallback credit token (beta, `fallback-credit-2026-07-01`) is what a refusal hands you for a retry on another model without a second caching charge, and another organization can't redeem it. The response is a 400 `invalid_request_error`:

```text
fallback_credit_token: does not belong to this organization
```

Have the worker use the credentials that sent the refused request. If you match on error text, allow for one variant: Amazon Bedrock and Claude Models on Google Cloud (Google managed) end the message with `this account` in place of `this organization`.